Ahead of a partnership meeting, a business development analyst needs background on five companies. His method so far has been to ask Claude about the first company, wait, ask about the second, and continue down the list. None of the five profiles depends on another, so the queue feels pointless.

Claude Cowork handles this with parallel work. When a task has independent parts, Cowork runs them at the same time instead of one after another. Researching five companies is one such task, and checking every contract in a folder is another. This ability belongs to Cowork and is not offered in Claude Chat. The analyst selects Cowork in the mode picker on the home page, names the five companies, describes what each profile should cover, and comes back to review the finished result.